**Being ready for the questions a debater is likely to get**

Some challenges in a debate can be foreseen from the position being defended. Claude can identify the 5-10 most probable ones and help write short replies, for example 30 seconds long, that are backed by evidence and avoid a rehearsed sound. The person practices them until they feel natural and conversational. These prepared replies are called response cards.